To print the log messages that a Model Context Protocol (MCP) server sends while a tool runs, a Python MCP SDK client defines an async function with one parameter and reads the message from that parameter's `data` attribute. The function is the logging callback, and the object passed to it is a `LoggingMessageNotificationParams`. It is registered through the `logging_callback` argument of `ClientSession`.

```python
async def logging_callback(params: LoggingMessageNotificationParams):
    print(params.data)
```